**Following up in a running conversation**

A support lead named Hana tagged Claude in a Slack channel about a customer's refund question, and Claude answered in a thread under her message. Three teammates now add details in that thread, and Hana keeps reminding them to tag Claude again so that it sees what they wrote.

She can stop reminding them. Once Claude Tag has joined a thread, every reply in that thread reaches it without another @-mention, and Claude replies there untagged. Her teammates only need to post inside the thread.

The exception is a quieted thread. Quieting is the control that turns Claude's unprompted replies off for a single thread, so if someone has quieted Hana's refund thread, Claude Tag no longer replies there without a mention.